Support for high-resolution image input came with Claude Opus 4.7 on April 16, 2026. The largest image resolution went up to 2,576 pixels on the long edge, from 1,568 before, which was meant to improve computer use, screenshot understanding, and document analysis. The feature is automatic and has no beta header. One cost to plan for is token use: an image might take up to approximately 3x more image tokens than on prior models.